Coming from older PHP libraries, the developer of a crossword-clue generator is used to counting commas and passing values in a fixed order. He wants one Claude API call to carry an optional retry setting and is trying to work out which position it belongs in.

Position is the wrong thing to look for. The Anthropic PHP SDK takes optional arguments as PHP named parameters, written `name: value`. Whenever a parameter has a default value, the name is mandatory when setting it. Here the optional request settings go in under `requestOptions:`:

```php
use Anthropic\Messages\Model;
use Anthropic\RequestOptions;

$result = $client->messages->create(
    maxTokens: 1024,
    messages: [['role' => 'user', 'content' => 'Write a clue for LANTERN']],
    model: Model::CLAUDE_OPUS_5_6,
    requestOptions: RequestOptions::with(maxRetries: 5),
);
```

The same style appears inside `RequestOptions::with(...)`, where `maxRetries` is labeled too.